`Services/` and `Models/` are two test folders in `anthropic-sdk-csharp`, Anthropic's official C# SDK repository, where hand-written tests do not go. The one exception is the `*MultiClientTest` wrappers, which subclass the generated service tests and belong there. The rule follows from how the `detect-breaking-changes` check works: it compiles the copies of these two folders from `main`, not the copies on the contributor's branch. A test in either folder that stops compiling therefore can't be fixed on a branch.